The IT lead at a staffing agency pays for Claude and has been asked by the account team to bring their Salesforce records into it. He assumes that a paid subscription is all it takes.

What he wants is Salesforce in Claude, the plugin Salesforce built to bring an organization's Salesforce data and workflows into Claude. A paid plan is one of the conditions: the plugin is in beta and is offered on all paid Claude plans. A further condition is approval from Salesforce, because the beta is open only to organizations that Salesforce accepts through its beta sign-up. His next move is to have an admin on the company's Salesforce account fill out the access request form on AgentExchange. The organization also needs access to the latest Sales Cloud enterprise edition to be eligible.